# Decision guide: appearance, controllers or Application Model in Dx Xaf

Dx Xaf is a Claude marketplace plugin of skills for DevExpress XAF (eXpressApp Framework). The three questions below separate three of its skills by the kind of work each one describes.

**Does the task involve reading or editing an `.xafml` file?** The skill for this is `devexpress-xaf-application-model`, and its description says to load it first, before any `.xafml` file is read or edited. It exists to change or explain the XAF Application Model, meaning the `.xafml` files that the Model Editor edits. `Model.DesignedDiffs.xafml` and `Model.xafml` are the two it names. Because the instruction concerns order, this question should be asked before the others.

**Is the goal to style UI elements dynamically?** That points to `devexpress-xaf-appearance`, which handles the XAF Conditional Appearance module. It covers `AppearanceAttribute`, used to control `FontColor`, `BackColor`, `FontStyle`, `Enabled` and `Visibility` on UI elements, and it also covers `AppearanceItemType`.

**Is the work about UI logic or user interaction?** `devexpress-xaf-controllers` fits here. Its subject is XAF Controllers and Actions, the means of implementing that logic. It includes `ViewController`, `ObjectViewController<ViewType,ObjectType>` and `WindowController`, along with lifecycle stages such as `Activated` and `Deactivated`.

As a quick test, a request to explain `Model.xafml` belongs to the first skill, a request to change an element's `BackColor` dynamically belongs to the second, and a question about what to do when a `ViewController` is activated belongs to the third.